**Naming question. For before/after copies of an edited file in a `/claude-api build-eval` variant, I've been using `system.old.md` and `system.new.md`. Close enough?**

Those names don't follow the pattern that the report builder reads. Each file you edit in a non-baseline variant gets two snapshots in the variant directory: the version before the edit as `<name>.before.<ext>`, and the version after it as `<name>.<ext>`. The after copy has no extra marker. For an edited `system.md` in `v1`, that gives:

```
v1/system.before.md
v1/system.md
```

Repeat this for every edited file, so three edited files mean six snapshots. The pairs feed the report's cumulative vs-baseline diff, and without them that diff is absent, with no error to alert you. The `baseline` directory doesn't need snapshots.